For a public sector organization, an update to the SAML identity provider (IdP) configuration is recorded in the Claude Compliance API feed, read with `GET /v1/compliance/activities`. The entry includes the booleans `idp_saml_config_updated` and `magic_link_toggled`. It may also include `magic_link_enabled`, which can be true, false, null or absent. The type string for this entry is `claude_pubsec_identity_configured`. An excerpt without `actor` and the other common fields:

```json
{
  "type": "claude_pubsec_identity_configured",
  "idp_saml_config_updated": true,
  "magic_link_toggled": false,
  "magic_link_enabled": null
}
```